A developer gave a pull-request assistant a `run_linter` tool by describing it in the agent's definition with `"type": "custom"`. The agent asks to lint a file, and then nothing happens. In Claude Managed Agents (beta header `managed-agents-2026-04-01`), a custom tool is executed by the client. Once the agent calls it and the call is allowed, the developer's code runs the linter and reports the output with a `user.custom_tool_result` event:

```bash
curl -X POST https://api.anthropic.com/v1/sessions/$SESSION_ID/events \
  -H "Content-Type: application/json" \
  -H "x-api-key: $ANTHROPIC_API_KEY" \
  -H "anthropic-version: 2026-10-21" \
  -H "anthropic-beta: managed-agents-2026-04-01" \
  -d '{
    "events": [
      {
        "type": "user.custom_tool_result",
        "custom_tool_use_id": "sevt_abc123",
        "content": [{ "type": "text", "text": "No linting errors found." }]
      }
    ]
  }'
```

The `custom_tool_use_id` field identifies the call being answered, and `content` is an array of content blocks holding the linter's output as text.